A tools engineer at an indie audio-plugin company has blocked out an afternoon to script a report on how much the team leans on Anthropic's coding assistant. The company uses it through its AWS account, and the engineer expects both a reporting endpoint and a separate page to check the numbers against.

For Claude Code used through Claude Platform on AWS (the Anthropic-operated service with AWS access control and billing), neither exists at present. The Claude Code Analytics API is not currently offered there. Claude Code usage shows up in the general usage view, with no dedicated screen, so that view is the place to look.

One more assumption needs removing from the plan: the Claude Code workspace with automatic rate limits is also unavailable on Claude Platform on AWS. The team shouldn't count on that workspace to apply limits to Claude Code traffic.